The inventory-planner skill, part of Anthropic's small-business plugin in the GitHub repository anthropics/knowledge-work-plugins, has Claude work out two sales velocities for every item it reviews. Velocity here means units sold per day.

```
7-day velocity  = units sold in the last 7 days ÷ 7
28-day velocity = units sold in the last 28 days ÷ 28
```

Both rates are always computed. The skill does not ask Claude to choose the better of the two, since the distance between them says something about how the item is selling.